To learn how many old transcript lookups the server dropped, the developer of a language-school placement agent compares his message list before and after each call. The two always match, so he suspects that trimming is broken.

They match because context editing, a beta feature of the Claude API (header `context-management-2025-06-27`), works server-side, and the application keeps the full, unmodified history. The evidence is in the response, under `context_management.applied_edits`. For tool result clearing (`clear_tool_uses_20250919`), the strategy that removes older tool output, an entry looks like this:

```json
{
  "type": "clear_tool_uses_20250919",
  "cleared_tool_uses": 8,
  "cleared_input_tokens": 50000
}
```

`cleared_tool_uses` counts the tool uses cleared, eight in this example, and `cleared_input_tokens` reports the 50,000 input tokens removed with them. A streamed reply carries the list in its final `message_delta` event.